**`BetaRefusalFallbackMiddleware`: refusal recovery that lives in the client**

`BetaRefusalFallbackMiddleware` is registered on the Anthropic Python SDK client and supplies refusal fallback, meaning that another model takes over a request that the first model declined. It is the option for platforms where the beta server-side `fallbacks` parameter is not usable. Amazon Bedrock, Vertex AI and Microsoft Foundry do not offer `fallbacks`. Claude Platform on AWS is a slightly different case: the parameter is not listed for it, and the middleware is the route to take there too.